**Q: We have a long list of processes we could hand to a Claude agent. How do we pick, and is anything a bad fit?**

Choose tasks that are high in value and low in error cost. Claude agents excel at complex, knowledge-intensive work where mistakes won't cause major damage. Writing code is a perfect example: it requires significant expertise, yet errors can be caught and fixed without catastrophic consequences. Claude Code and Computer Use both fit this profile, since they tackle complex problems where mistakes are manageable.

Avoid using agents for high-stakes decisions where an error could have serious economic or safety impacts. For each item on your list, ask whether the work is valuable and demanding, and whether a mistake could be caught and fixed.